No network use, and nothing beyond the Python standard library: those are the implementation claims in one Claude marketplace listing for a plugin that hash-seals a pre-registered methodology. The same listing states that the plugin works with any model and in any field. These claims come from the listing for MethodSeal, whose pre-tool-use hook blocks edits to sealed files unless the change is openly logged first.